A security reviewer, about to adapt a demo agent, asks what extra access it was given so that it could check its own backend. The CLAUDE.md of Anthropic's archived riv2025-long-horizon-coding-agent-demo repository lists this under the issue #22 backend verification fix.

AWS data-plane commands were added to the agent's security allowlist: DynamoDB scan/query, CloudWatch logs and Lambda invoke. The CDK stack gained IAM permissions, named `AgentCoreBackendTestPolicy`, scoped to canopy-* resources. The agent's instructions changed too. The prompts were updated with examples of backend-verify.cjs, the script that runs shell commands and saves result and console files, for all test categories. The initial and continuation messages in `claude_code.py` received category-specific verification guidance.

The README advises anyone adapting the code to review the IAM policies, command allowlist and test-verification gates against their own threat model before deploying to an account holding real workloads or data.